**Q: I wrote a script that posts to Claude Code's cross-session messaging inbox socket. It opens the connection first, spends a minute building the payload, and then finds the socket closed. Why?**

Your script is hitting a timeout. Cross-session messaging lets Claude Code sessions send messages to one another, and scripts can post to its inbox socket. Claude Code 2.1.243 (August 25, 2026) changed that socket to close connections that send no complete line within 30 seconds. A minute of preparation on an open connection exceeds the limit, and a partial line does not count, because the condition is a complete line.

Reorder the script: build the payload first, connect once the data is ready, and then send the complete line.